**My Zoom app's OAuth login keeps failing and I suspect the redirect URI. I'm getting an error code somewhere in the 4700s. Is that even an OAuth code, and where do I look it up in Claude's Zoom plugin?**

A code from 4700 to 4741 is in the OAuth range. The partner-built Zoom plugin for Claude, in Anthropic's knowledge-work-plugins GitHub repository, has an OAuth skill whose troubleshooting page on redirect URI issues gives the common OAuth error codes as 4700-4741. That page is `redirect-uri-issues.md`, and it does not explain individual codes. For the details of a specific error, it sends you to the skill's complete error reference, `oauth-errors.md`, linked as `../references/oauth-errors.md`.